Every job on Elena's mobile app needs the device emulator on her laptop. Her teammate Sam mostly works on code that runs anywhere and only now and then needs a local database.

They should choose differently about Claude Code Projects, the public beta (Pro, Max, Ultra, Team, and Enterprise plans) where Claude starts a thread per task, each a cloud session by default.

Elena should skip the project. When every task needs your machine, whether for an emulator, a local database, or an API behind your VPN, use a local session, or agent view to run several at once.

Sam can stay in a project and ask Claude to run the occasional database task's thread on his computer. If work only needs local files, uploading them to the project is enough.